**How do I check that my eval's judge is grading fairly?**

*I'm about to iterate on a Claude app using an eval scored by a judge. What's a practical way to sanity-check the grading beforehand?*

Pick a handful of the lowest-scoring baseline cases and read three things for each: the model's actual output, the judge's reasoning, and the expected value. Ask whether the judge graded fairly and whether the ground truth is correct. Do it before round 1 of hill-climbing, the cycle of changing the app and re-running the fixed eval. If the rubric or an expected value is wrong and you miss it, every round goes toward chasing a harness fix for what is really a measurement error.